**No sandbox found, yet the code still runs**

A property-management app runs a tenant-email agent on self-hosted Claude Managed Agents on Kubernetes. A session ended a while ago, but strange requests continue. The engineer looks up the sandbox by session ID, is sure of the ID and namespace, and gets an empty result.

The dispatcher explains this. It is the component that starts sandboxes on Kubernetes, and it deletes a session's sandbox minutes after the session ends. The lookup then has nothing to find, while the pod can remain in `Terminating`. In that state its code can keep running for up to 6 minutes on a `Ready` node.

Deleting again doesn't always shorten that, and `--force` merely hides the pod. The engineer decides whether to copy the files, since `/workspace` can go with the pod, then lists the pods to find it and end its processes:

```bash
kubectl -n cma get pods -l anthropic.com/role=sandbox -o wide
```